Suppose a coding agent notes a team's naming conventions on Monday and should still have those notes in a new session on Friday. Claude Managed Agents (beta) covers this need with a workspace-scoped resource whose contents outlast any single session: the memory store. The developer creates the store, then attaches it to each session that should use it by listing it in `resources[]` when that session is created. The notes are kept in the store as text documents of up to 100KB each.